**Q: Besides answering data questions, what account admin does Subtotal: For Brands cover?**

Subtotal: For Brands, the Claude plugin for brands that use Subtotal, lets a user manage five kinds of things: product groups, Link tokens, webhooks, flows and team invites. A user can also disconnect a connection. These abilities come in addition to retailer management, where you enable or disable a retailer and control who sees it in Subtotal Link. Since administrative work alters the account, note how the plugin labels its tools: those that change the account are marked as write actions, and those that remove or overwrite something are marked as destructive.